**Kerberos, certificates, and `ssh_config` in Claude Desktop SSH remote sessions**

An organization whose OpenSSH build supports Kerberos (GSSAPI), certificates, and `ssh_config` gets that same support when Claude Desktop authenticates to a remote host from a Mac or Linux device with default settings. The reason is that on those two platforms the app connects through the device's OpenSSH client by default, not its built-in SSH client. On Windows devices, the host determines which client is the default.